**Staging works fine, but our newly built production environment gets `Deployment not found` from Claude in Microsoft Foundry with identical code. Ideas?**

Run three checks against production; they apply to `Model not found` as well. First, confirm that the model was actually deployed there. Second, compare the request's `model` value (`Model` in C# and Go) with the production deployment's name. The default name is the model ID, such as `claude-opus-5-6`, but if someone picked a custom name, the request has to use that. Third, verify that the model or deployment is available in the Azure region that production uses, which is worth a close look if staging sits in a different region.